**A conversation over a pairing session: what `beta` in the code means**

Mei was reading a Python SDK snippet for Claude Managed Agents, where `client` is the SDK client and `agent` is an agent created earlier, meaning a reusable, versioned configuration of model, system prompt, tools, MCP servers and skills.

```python
for version in client.beta.agents.versions.list(agent.id):
    print(f"Version {version.version}: {version.updated_at.isoformat()}")
```

"It prints the agent's version history," she said. "I see `beta` in the call. Is that just because we're on the Claude API?"

Daniel said no. Agent configurations also run on Amazon Bedrock, Claude Platform on AWS, and Claude Models on Google Cloud (Anthropic managed), and the Managed Agents API is Beta on each of those three, as it is on the Claude API.

"Then one of them probably has fewer models."

"Coverage is identical: all models on all four," he answered. "The thing to watch is Amazon Bedrock, where parts of agent setup work differently."

Mei asked how beta features are reached in general. Daniel explained that beta headers do that job on Claude Platform: they grant access to experimental features and new model capabilities before those join the standard API, and agent configurations require one.

Her last question was which data handling status applies. Daniel listed the three endpoints that share the Managed Agents status: `/v1/agents`, `/v1/sessions` and `/v1/environments`. For HIPAA they are "Not eligible". For zero data retention (ZDR) they are "Not eligible" too, and the lone ZDR exception is self-hosted Managed Agents under Legacy ZDR.